**Q: A teammate keeps bringing up Claude Code. Is it just a chat window where I paste in snippets one file at a time?**

No. Claude Code is an agentic coding tool, meaning it takes actions in your project itself. It reads your codebase, edits files, runs commands, and integrates with your development tools. As an AI-powered coding assistant, its purpose is to help you build features, fix bugs, and automate development tasks. Because Claude Code understands the entire codebase, it can work across multiple files and tools to finish a job, so the work is not confined to one pasted file. You can use it in your terminal, your IDE, a desktop app, or a browser.